Claude Code's `sandbox.allowNestedUserNamespaces` setting lets developers on Linux who test in a browser leave the sandbox turned on. Tools like Chromium need to create user namespaces in order to run, and setting the option to `true` permits sandboxed commands to create them. Anthropic notes that the sandbox's restrictions should not be relied on while the option is active, since code from a sandboxed command can end up running outside it.